**The `Run` delegate of a C# `BetaRunnableTool`**

`Run` is the delegate that the Claude C# SDK's tool runner (beta) invokes when Claude calls a tool defined as a `BetaRunnableTool`. It is written as `(toolUse, _) => ...`. Arguments arrive in `toolUse.Input`, indexed by parameter name and read with a typed getter such as `GetDouble()` or `GetString()`. A text result goes back through `Task.FromResult<BetaToolResultBlockParamContent>`.

```csharp
Run = (toolUse, _) =>
{
    var a = toolUse.Input["a"].GetDouble();
    var b = toolUse.Input["b"].GetDouble();
    return Task.FromResult<BetaToolResultBlockParamContent>($"{a + b}");
},
```